The Patsnap IP Plugin is a plugin made by Patsnap and listed in the Claude plugin marketplace. It brings patent search, analytics and intellectual property (IP) intelligence into an AI assistant. Its listing names several kinds of work it supports: prior art, freedom-to-operate (FTO) research, patent landscapes "and more." According to that same listing, every finding the plugin produces is traceable to its source.